`transcripts_storage` in the Admin API's External Storage attach request names the customer-owned bucket for Transcripts and Safety Cases under Enterprise Frontier Safeguards (EFS), in beta. When the request refuses that bucket, it returns a 400 error. A failed check changes nothing, so a `safeguards_storage` in the same request isn't attached either. If the error says that storage can't be attached for transcripts yet, contact your Anthropic account team. For any `check` other than `transcripts_support` and `already_registered`, fix what its `message` says and send the request again.